**Beta headers and the Mantle client for Go on Bedrock**

When a Go program calls Claude on Bedrock with beta headers, those headers travel in the request body, a routing that `anthropic-sdk-go` adopted on 2025-11-05 in release 1.17.0. Developers looking for the Mantle client for Bedrock need a much newer build of the Anthropic Go SDK, because that client, named `AnthropicBedrockMantle`, first shipped on 2026-04-07 in release 1.32.0.